**How long does web fetch cache a page? I'm reading a live scoreboard and want to time my requests around the expiry.**

Don't plan around a fixed duration. The Claude API's web fetch tool caches results to improve performance and cut redundant requests, so content may lag behind the live page. The caching is managed automatically and may change over time for different content types and usage patterns.

For a rapidly changing source like yours, bypass the cache:

```json
{
  "type": "web_fetch_20260309",
  "name": "web_fetch",
  "use_cache": false
}
```

This needs `web_fetch_20260309` or later, and the default is `true`. Fresh fetches have higher latency, so reserve the setting for fast-changing pages or explicit user requests. Microsoft Foundry deployments hosted on Azure support only `web_fetch_20250910`, without cache bypass.